**Building an internal inventory of our Claude Developer API keys. Is there an API for that, and will the full key strings land in my output?**

Yes to the API, no to the full strings. Organization admins who automate key management can use Admin API endpoints such as List API Keys and Retrieve API Key. The Admin API is the part of Claude Platform that manages an organization.

These endpoints return a partly hidden hint of each key's secret and never the secret itself. They also report `status`: `"inactive"` for a disabled key and `"active"` for one that was re-enabled. A deleted key still appears in List API Keys with `status: "archived"`, so account for those entries when your inventory counts keys.